**Walk me through one tool call in a self-hosted sandbox, step by step. I'm fuzzy on which side does what.**

Take an agent in Claude Managed Agents (beta) that needs to read a config file.

1. Claude, running on Anthropic's side, determines that a file tool is the next call.
2. Your worker, a program you run on your own machines, carries out that call.
3. The worker sends the result back, and Claude determines which tool to call next.

Bash calls follow the same loop. The choice of tool sits with Claude at Anthropic, and the execution sits with your worker. A worker can also serve custom tools. It does not carry out every tool, though: web search and web fetch run on Anthropic's side, and Anthropic connects to the agent's MCP servers.